Amara teaches an evening programming class and has just saved a file that teaches an agent to roll dice. Before showing it to her students, she wants to watch it run once on her own machine.

The file is an Agent Skill, saved as `.agents/skills/roll-dice/SKILL.md`, and she can test it in VS Code with GitHub Copilot installed:

1. Open the project in VS Code.
2. Open the Copilot Chat panel.
3. Select **Agent** mode from the mode dropdown at the bottom of the chat panel.
4. Ask something that matches the skill, such as "Roll a d20".

The agent should activate `roll-dice`. Because the skill works by running a terminal command, the agent may ask for permission first, and Amara allows it so that the command runs. The agent then returns a random number between 1 and 20.